# Where the ip-legal interview gets its information

Setup for `ip-legal`, the intellectual property plugin in Anthropic's `anthropics/claude-for-legal` repository, is run by the cold-start-interview skill. The skill reuses one file that the legal plugins share and forbids Claude to draw on personal material.

The shared file is the company profile, kept at `~/.claude/plugins/config/claude-for-legal/company-profile.md`. It holds nine items: practice setting, company name, industry, what the company sells, size, jurisdictions, regulators, risk appetite and escalation names. None of these should be asked again once the file exists. Questions about playbook positions, review framework, house style and supervision model are treated differently and remain with each plugin.

Claude's handling depends on whether the file is found. An existing profile is read and summarized in one line giving name, practice setting, company, industry and jurisdictions. The user may confirm it or say "update" to change it, and a confirmation lets Claude move directly to the plugin-specific questions. A missing profile means that `ip-legal` is the first plugin this user has set up. In that case Claude asks the company questions after the orientation and the quick-or-full choice, saves the answers using the template `references/company-profile-template.md` from the plugin root, tells the user that the other legal plugins will read the profile and skip those questions, and then goes on to the plugin-specific part.

The professional profile itself is built fresh from what the user types and the documents the user explicitly shares. The skill bars Claude from reading personal Claude history, unrelated conversations or the home-directory CLAUDE.md, and from filling gaps with ambient context, prior sessions or user memory. When a relevant detail has already come up in the current conversation, Claude must ask before using it, and nothing personal enters the profile unless the user types or approves it.